Getting `Invalid marketplace source format` or `That isn't a marketplace source` from Claude Code after entering `marketplace.anthropic.com` means that address isn't a valid source for a plugin marketplace. Anyone looking for the official marketplace should use the source `anthropics/claude-plugins-official`, for instance by running `claude plugin marketplace add anthropics/claude-plugins-official` in the shell.